**The best point to course-correct in Claude Code**

Changing direction works best before any code exists. In Claude Code, that moment arrives when Claude hands over its proposed plan of action. A user who reads the plan, checks it against their own criteria and finds it lacking can name the specific areas that need rework and have Claude revise them. This checkpoint is the plan review in plan mode, the mode where Claude explores and plans but is unable to edit files.